A brand manager gets a perfectly usable slide deck from a Claude agent in Notion, yet it doesn't read like anything her company would send. The agent can clearly make slides. What is missing is the house style.

Notion product manager Eric Liu sees this as the job of skills. Speaking with Anthropic about External Agents, which Notion built on Claude Managed Agents, he said skills are more about how you do something and not so much whether the agent can do it. The point is less knowing how to make a PowerPoint and more saying, "this is our flavor of PowerPoint. This is how we like it written." On that view, the brand manager's remedy is a skill expressing her team's preferences, and Notion lets users bring in their own skills for their own Claude agent.